**I added my API's host to the `networking` list on my Managed Agents vault credential, but the sandbox still can't reach it. What did I miss?**

Most likely the environment. Claude Managed Agents (beta) has two separate settings here. The credential's `networking` says which hosts the real secret may be sent to, but it does not open those hosts. The environment must allow them too. In a `limited` cloud environment, that means listing the host in `allowed_hosts`, as in this Python SDK call (`api.example.com` stands in for your host):

```python
environment = client.beta.environments.create(
    name="support-agent",
    config={
        "type": "cloud",
        "networking": {
            "type": "limited",
            "allowed_hosts": ["api.example.com"],
        },
    },
)
```